**Picking a host for Claude next week. Where does keep-tail compaction run, and is the choice of platform irrelevant?**

The platform matters, because each one supports its own set of models. Keep-tail compaction summarizes a conversation's older turns and keeps recent ones verbatim after the summary. It is in beta (`compact-2026-09-04`) through the Messages API on the Claude API, Amazon Bedrock, Amazon Bedrock (bedrock-runtime), Claude Platform on AWS, Claude Models on Google Cloud (Google managed), and Microsoft Foundry, whether hosted on Anthropic or on Azure. Coverage ranges from eighteen models on the Claude API to seven on Foundry hosted on Azure. Claude Opus 5.6 shows the gap: it is supported on the Claude API but isn't listed for Amazon Bedrock or Azure-hosted Foundry. On bedrock-runtime, access is through InvokeModel, with the beta in the request body.